More than 30% of the pull requests (PRs) merged internally at Cursor were attributed to agents working in isolated virtual machines (VMs), one per agent. The claim appears in the description of the Code with Claude session presented by Alexi Robbins, which says the approach is "now behind 30%+ of Cursor's internal merged PRs." The agents in question are Cursor's cloud agents.